# Triage Log: Five Slack Requests for a Claude Tag Admin

An admin at a Claude Enterprise organization sorts incoming requests by asking whether each calls for a Bundle, the named set of access that Claude Tag attaches to Slack channels or workspaces. The Claude Tag API used below is in beta, and changes need the `write:claude_tag` scope.

**1. "Our three support channels need the same issue tracker and runbooks."**
Use a Bundle. Matching access across several channels, or across a whole workspace, is what a Bundle provides. If the access is sensitive, attach it only to private channels, since members can use a channel's Bundles through Claude.

**2. "Tell Claude to keep answers short in our channel."**
No Bundle is needed. Instructions aimed at one channel or one workspace belong in the Claude Tag settings.

**3. "The guidance that goes with the support tools is out of date."**
Update the Bundle. Instructions tied to a set of tools are one of the parts that the API can change. The others include GitHub repositories, the plugins that the Bundle loads, credentials for outside services, and allowed and blocked domains.

**4. "The project ended, so that channel should lose its tools."**
Detach the Bundle. Taking back access given to a channel or workspace is a standard Bundle task. Detaching removes a single attachment, so Claude keeps the access if the Bundle is also attached to the channel's workspace.

**5. "Can new teams get their tools automatically?"**
Yes. A pipeline can grant teams their tools by attaching Bundles through the API. This requester already uses Terraform, so the admin also points out that Claude Tag can be managed with Terraform.